**AskUserQuestion for architecture, stack and deployment**

AskUserQuestion is the tool a Claude Code slash command uses to ask the user a question with described options. The command-development skill in Anthropic's plugin-dev plugin names three example choices to route through it instead of through arguments: architecture pattern, technology stack and deployment strategy. Its stated reason is that they require explanation.

```markdown
Project name from argument: $1

Now use AskUserQuestion to choose:
- Architecture pattern
- Technology stack
- Deployment strategy

These require explanation, so questions work better than arguments.
```